**Q: I've run sprints for years and assumed a planning tool would fill the team right up to 100% of capacity. Is that what /sprint-planning recommends?**

It recommends less than that. The first tip in the `/sprint-planning` skill, from Anthropic's product-management plugin in the anthropics/knowledge-work-plugins repository, is to leave buffer: "Plan to 70-80% capacity. You will get interrupts." The reasoning is that interruptions will arrive during the sprint, so some capacity should stay uncommitted. For a team with 40 points of planned capacity, that range works out to a sprint load of 28 to 32 points. The plan's template shows sprint load as a percentage of capacity, which makes the target easy to check.